**Asked by a team lead:** We set a goal with `user.define_outcome`. Our run is paused right now, so nothing is executing. Shouldn't evaluation kick in during the pause?

**Answer:** It won't. In Claude Managed Agents (beta), what blocks evaluation of a defined outcome is an open workflow run, and a run (the background execution of a workflow program that the agent wrote) is open whether it is running or idle. A pause therefore doesn't release the evaluation. No evaluation starts until no run is open.

The turn in which the agent reads the run's result can start an evaluation. Watch for `workflow_run.status_ended` first, and keep in mind that the agent may start another run after reading a result, which again holds evaluation back while it is open.